**Decision guide: Meeting SDK events or webhooks and WebSockets in a Zoom integration**

The partner-built Zoom plugin in the GitHub repository anthropics/knowledge-work-plugins includes a guide called "Retrieve Meeting Details and Subscribe to Events". Its Pattern 3, "REST API + Meeting SDK Events (Client-Side In-Meeting)", chains two of the plugin's skills, `zoom-rest-api` → `zoom-meeting-sdk`. Four questions help decide whether that pattern fits or whether Zoom's server-side options, webhooks and WebSockets, are the better match.

1. **What are you building?** The guide recommends Pattern 3 for a custom meeting UI with real-time updates, for in-meeting participant tracking, for letting a user join a meeting from your web app, and for real-time UI state such as the active speaker or video on/off. It assigns backend processing to webhooks and WebSockets.
2. **Which meetings must you hear from?** Meeting SDK events are meeting-specific and come only from the meeting that the user joined. Webhooks and WebSockets are account-level and deliver events for all meetings.
3. **Where will the handler run, and with which credential?** Meeting SDK listeners run client-side in the browser and authenticate with an SDK signature, which is a JWT (JSON Web Token). Webhooks and WebSockets are server-side and use an OAuth access token.
4. **Which events do you need?** According to the guide, the Meeting SDK covers participant, audio/video, chat and recording events. Webhooks and WebSockets cover meeting lifecycle and participant events.

Participant events appear on both sides of the guide's comparison, so that need alone does not settle the choice. A participant list drawn in the browser of someone inside the meeting points to Pattern 3, while participant events processed on a server for all meetings in the account point to webhooks or WebSockets.